A contract-drafting tool waits for a lawyer to read each revision before the next request, so every turn follows a long gap. To stop the stored context from expiring, the developer wrote a timer that pings Claude Sonnet 5.5 every few minutes.

Those pings are keep-alive requests, which refresh the 5-minute entry of the Claude API's prompt cache (the stored prompt prefix that later requests reread cheaply). For this pattern the 1-hour cache setting costs less, so the timer should go.

Anthropic's triage measurement on Claude Sonnet 5.5 found keep-alive more expensive than the 1-hour setting when a pause of 6 minutes or more preceded every turn. Re-billing each keep-alive session's own tokens at 1-hour prices showed keep-alive costing 7% more at 6-minute pauses, 9% to 10% more at 20 minutes, and 66% to 73% more at 45 minutes.